Marco's sailing-club chatbot begs Claude in the prompt to "write the city on its own line" so that his code can scrape it out for a weather lookup. He would rather describe the lookup's inputs properly.

In a Claude Messages API request (`POST /v1/messages`), a tool can be defined in the `tools` array as an object with a `name` and an `input_schema`:

```json
"tools": [
  {
    "name": "name",
    "input_schema": {
      "type": "object",
      "properties": {
        "location": {
          "description": "The city and state, e.g. San Francisco, CA",
          "type": "string"
        },
        "unit": {
          "description": "Unit for the output - one of (celsius, fahrenheit)",
          "type": "string"
        }
      },
      "required": ["location"]
    }
  }
]
```

The schema has the type `object`, and each entry under `properties` carries a `type` and a `description`. Only `location` appears in `required`, while `unit` is left out of that list. The `tools` array sits at the top level of the body, beside `model`, `max_tokens` and `messages`. Marco swaps the stand-in value `"name"` for his own tool's name.